An IT administrator, Oksana, gets a ticket from a Windows developer. Local file paths in his Claude Code session open with `Ctrl`-click, but a path on the company file share shows up as ordinary text and cannot be clicked. He assumes it is a bug.

The behavior is intentional in Claude Code's fullscreen rendering, the research-preview mode that handles mouse clicks inside the app. A network path, also called a UNC path, looks like `\\server\share\file.ts`. Claude Code renders such paths as plain text with no link.

The reason is a credential risk: opening a network path can send the user's Windows credentials to the host that the path names. Oksana can close the ticket by explaining that the missing link on UNC paths is expected.